Before bumping an Anthropic SDK dependency to a new major version, a developer needs a change list that can be trusted over any other account of the upgrade. That list is maintained in the SDK's own repository on GitHub and concerns the package upgrade itself, such as the Python SDK's step from 0.x to 1.x. Anthropic's authoritative document for this purpose is the SDK major-version upgrade guide.